**The `ttl` key in `cache_control`**

`ttl` sets the time-to-live, meaning the lifetime, of a prompt cache entry in the Claude API. It sits inside the `cache_control` object next to `type`. When it is left out, an entry marked `{"type": "ephemeral"}` gets the default of 5 minutes. The value `"1h"` gives the entry a 1-hour lifetime. Both variants as Python dictionaries:

```python
{"type": "ephemeral"}                # default TTL: 5 minutes
{"type": "ephemeral", "ttl": "1h"}   # 1 hour TTL
```